Before starting a colleague's tunnel stack, a release manager wants to know exactly which images will be pulled and what they can write to. The `docker-compose.yaml` written by `/create-docker-mcp-tunnel` (mcp-tunnels plugin) pins its two tunnel images by digest, the `sha256` value after the image name.

The first service is Anthropic's mcp-proxy, which is started with `-config /etc/mcp-proxy/config.yaml`. Its config file and the `./data` directory are both mounted read-only, marked `:ro`.

```yaml
  mcp-proxy:
    image: us-docker.pkg.dev/anthropic-public-registry/images/mcp-proxy@sha256:6b9adedbf2763143ec72f106ecaf0ce7fd3294e89b208f54a1db97a33d14c5ba
    command: ["-config", "/etc/mcp-proxy/config.yaml"]
    volumes:
      - ./config/mcp-proxy.yaml:/etc/mcp-proxy/config.yaml:ro
      - ./data:/data:ro
    restart: unless-stopped
```

The second service is cloudflared, the tunnel agent that makes the outbound-only connection to the Anthropic tunnel edge. Its image is `cloudflare/cloudflared`, pinned in the same way:

```yaml
    image: cloudflare/cloudflared@sha256:6b599ca3e974349ead3286d178da61d291961182ec3fe9c505e1dd02c8ac31b0
```